Marcus maintains help-center content for a small accounting app. His server sends Claude a long prompt with many style rules, and when a reply breaks some of them, he presses a retry button and hopes that the next attempt comes out clean.

Two-step chaining replaces the retry button. Chaining means splitting a task into smaller requests that run in sequence, and for constraint violations in a complex prompt it looks like this:

1. First request: send Claude the original prompt with all of its constraints, accepting that the result will be imperfect.
2. Second request: give Claude that result and ask for a revision, using specific, focused instructions.

Marcus leaves his long prompt unchanged. He adds one server step that takes the draft and sends it back to Claude with a short list of fixes, such as removing emojis and replacing unprofessional wording.